MakeBox for Pinterest, a plugin in the Claude marketplace, does more than create Pinterest Pins. Its listing names four further areas: Pinterest boards and sections, a content calendar, analytics and trends, and a visual workspace in the chat. These sit alongside the plugin's core job of creating, publishing and scheduling image, carousel and video Pins from Claude.